Skipping the Platform Zero Data Retention terms is possible for certain offerings built on Claude, but only with Anthropic's confirmation. The case arises when end users, meaning people outside the company who use its product or service, are unable to direct or prompt the model. The company classifies every offering and also asks its account team how the eligibility check for zero data retention applies, how traffic should be separated, and how many user profiles are needed. The exemption holds if the account team confirms the company has only non-promptable offerings.